**Opting into the new task system (SDK 0.2.19 and 0.2.20)**

The new task system was opt-in when release 0.2.19 of the TypeScript Claude Agent SDK introduced a switch for it, and release 0.2.20 repeated the same announcement. A developer who wanted the task system assigned the value `true` to an environment variable. The name of that variable was `CLAUDE_CODE_ENABLE_TASKS`.